**My manager wants to pilot a model that's more recent than the server build we're running. Is that even possible with self-hosted Claude Managed Agents, and will it involve a restart?**

It's possible. A self-hosted Claude Managed Agents server can run a model newer than its own release, and the work involved depends on `inference.provider`, the setting that decides where model calls go.

With `anthropic` (the Claude API) or `bedrock` (Amazon Bedrock), there's usually nothing to change. With `vertex` or `foundry`, you add the model to `model_id_overrides`, and with `gateway`, you add it to `model_map`.

A restart follows from a settings change: whenever you edit a setting to bring in the model, restart your servers. Plan for one on `vertex`, `foundry` or `gateway`, and on the other two if you end up changing something.